**Q: I maintain scripts for both Claude Platform on AWS and Google Cloud (Anthropic managed). When updating a vault credential, is the workspace specified the same way on each?**

No, the two examples for the beta Update a Credential endpoint put the workspace ID in different places. Claude Platform on AWS passes it as a request header:

```bash
-H "anthropic-workspace-id: $ANTHROPIC_AWS_WORKSPACE_ID"
```

Google Cloud (Anthropic managed) places it in the URL path, after `workspaces/`:

```
https://claude.googleapis.com/v1/projects/$ANTHROPIC_GOOGLE_CLOUD_PROJECT/locations/global/workspaces/$ANTHROPIC_GOOGLE_CLOUD_WORKSPACE_ID/invoke/v1/vaults/$VAULT_ID/credentials/$CREDENTIAL_ID
```

So the AWS URL, `https://aws-external-anthropic.$AWS_REGION.api.aws/v1/vaults/$VAULT_ID/credentials/$CREDENTIAL_ID`, contains no workspace segment, and the Google Cloud example sends no `anthropic-workspace-id` header. The variable names differ too: `$ANTHROPIC_AWS_WORKSPACE_ID` for AWS and `$ANTHROPIC_GOOGLE_CLOUD_WORKSPACE_ID` for Google Cloud. Both requests include `anthropic-beta: managed-agents-2026-04-01`.